**One agent writes, another verifies**

Pairing an agent that writes with an agent that checks the result is known as a writer-verifier pattern. Claude Opus 5 uses this pattern effectively when it coordinates subagents, and the agents on its teams seldom overwrite one another's output. A warning comes with this capability: where cost matters, put a cap on how much Claude Opus 5 delegates to subagents.